A mobile banking team's coding agent, built on Claude Fable 5.2, keeps dying partway through tasks. The developer checks the logs, sees that nearly every reply is short, and concludes that the reply-length limit cannot be responsible.

It can be. `max_tokens` on the Claude API caps each single response, and one longer turn can end an agent's whole attempt. On Anthropic's internal repository tasks, almost every turn finished far below 16,384 tokens. With a higher cap, only 1.7% of Claude Fable 5.2's turns passed that length. Yet a 16,384 cap ended 85% of its attempts. A higher cap buys room for the rare long turn, which typical reply lengths do not reveal. The developer should look for `stop_reason: max_tokens` in failed runs, set `max_tokens` to 64,000 (or 128,000, the maximum, when a cut-off is costly), and stream the responses.